A construction company's app answers site managers' questions about building specifications. Each specification is sent to Claude by its file ID, and a few are passed as a URL. When the developer, Tomasz, tried to measure the size of these requests in advance by reusing the same messages, the files couldn't be counted.

This is a known limit of token counting in the Claude API: `client.messages.count_tokens()`, the Python call that returns a request's input tokens, can't count a file sent by URL or by file ID. The fix is to give `count_tokens()` the file as base64, meaning the file's contents encoded as text inside the request. Only the counting call needs this form. Once the count comes back under his limit, the real request can still send the specification by file ID or URL, so Tomasz keeps his existing sending code unchanged.